The manager of a driving school receives the same kinds of messages all week. Some people ask about lessons, some want an appointment, and some are only browsing. The messages arrive through the school's website and through WhatsApp, and he wonders whether one tool could cover both places.

The Landbot plugin in the Claude Marketplace addresses this case. It is made by Landbot and lets a user build and publish AI agents and chatbots in Landbot from a coding agent. According to its listing, those agents and chatbots can qualify leads, book meetings and answer customer questions. Qualifying leads means sorting likely customers from casual enquirers, which matches his browsers; booking meetings matches the appointment requests; and answering customer questions matches the enquiries about lessons. The listing names two places where this happens, "on your site and on WhatsApp", and these are the two channels the school uses.